An editor who runs the blog for a gardening-tools retailer has two questions about a rival: what it publishes, and what its customers grumble about.

Each competitor profile produced by the `competitive-brief` skill, in the Marketing plugin of Anthropic's `knowledge-work-plugins` repository, has a part for each question. The content strategy part covers blog frequency and topics, the content types produced (ebooks, webinars, case studies, tools), social media presence and engagement approach, thought leadership themes, and SEO strategy observations, meaning the terms the competitor appears to target. The weaknesses part covers gaps in the competitor's messaging or positioning, areas where it is vulnerable, and customer complaint or criticism themes drawn from reviews. She runs `/competitive-brief` with the rival's name and reads those two parts for her answers.